**What researchers can do with the Owkin connector**

The Owkin connector in Claude, which links Claude to Owkin's Pathology Explorer agent, supports three kinds of research work on H&E slides from the TCGA database. It detects cell types automatically from pathology images. It analyzes tumor micro-environments spatially. It also lets researchers validate hypotheses through survival analysis at the level of a cohort. The integration is for Research Use Only.